Searching npm for an Anthropic TypeScript library, a freelance developer named Idris finds three packages with similar names and can't tell which one his client's project needs.

The choice depends on the endpoint the code will call. `@anthropic-ai/sdk` talks to the direct Claude API at api.anthropic.com. `@anthropic-ai/vertex-sdk` is for the `:rawPredict` publisher-model API. `@anthropic-ai/google-cloud-sdk` serves Claude Models on Google Cloud (Anthropic managed), the first-party Claude API delivered through Google Cloud and authenticated with a Google bearer token.

His client said the app must use the Anthropic-managed offering on Google Cloud, so Idris picks `@anthropic-ai/google-cloud-sdk`. Had the requirement been api.anthropic.com, he would have used `@anthropic-ai/sdk`, and for `:rawPredict` calls he would have chosen `@anthropic-ai/vertex-sdk`.